**Which permission backs each write action Claude takes in Microsoft 365**

With write tools enabled and the updated permission set consented to, Claude's Microsoft 365 connector can act for a user. Sending or forwarding mail uses Mail.Send, while handling drafts and moving or labeling messages uses Mail.ReadWrite. Categories, inbox rules and automatic replies fall under MailboxSettings.ReadWrite. Creating, changing, deleting or answering events needs Calendars.ReadWrite. File and folder changes in OneDrive and SharePoint need Files.ReadWrite.All, and deletions land in the recycle bin. In Teams, chat messages use ChatMessage.Send, channel posts and replies use ChannelMessage.Send, and new chats use Chat.Create.